**Urgent: a debug log printed our pod's Entra token. How do we cut off Claude access?**

Disable the federation rule. In Anthropic's Workload Identity Federation, the rule is what matches an Entra token's claims and lets the token be exchanged for an Anthropic access token, so disabling it is the response to a leaked Entra token.

Afterwards, review how tightly the rule is scoped. Matching on `oid`, the claim that holds the managed identity's object ID, limits which identities can exchange a token:

```json
"claims": {
  "oid": "9f8e7d6c-1a2b-3c4d-5e6f-...",
  "tid": "<TENANT_ID>"
}
```

Check the issuer's `max_jwt_lifetime_seconds` as well, since a longer accepted lifetime keeps a leaked token exchangeable for longer.